**Q: How do I switch on agent teams in Claude Code?**

Set the environment variable `CLAUDE_CODE_EXPERIMENTAL_AGENT_TEAMS` to `1`. You can do that in your shell environment, or put it under `env` in settings.json:

```json
{
  "env": {
    "CLAUDE_CODE_EXPERIMENTAL_AGENT_TEAMS": "1"
  }
}
```

Either location works. Until the variable is set, agent teams (multiple Claude Code instances coordinated by a lead session) stay disabled, which is the default for this experimental feature. Two caveats apply once it's on. Claude spawns teammates only in an interactive session, and a subagent that Claude names launches as a teammate, so a team can form without your asking for one.